An office manager at a heating and cooling contractor rereads the company site and finds every sentence pleasant and none of them useful. She wants wording that an AI assistant could repeat to a customer without distortion.

Anthropic's small-business plugin defines the target in the seo-ai-visibility skill's content rewrite guide: a quotable passage is a specific, checkable fact in a complete sentence. Its examples pair good wording with the wording it replaces:

- "Tune-ups start at USD 89 and take about an hour." instead of "Competitive pricing on our comprehensive service."
- "Emergency service, 7 days, usually on site within 2 hours." instead of "Fast, reliable response when you need us most."
- "Family-owned since 2009. NJ HVACR license 19HC00123400." instead of "Decades of trusted experience."

Named towns likewise replace "Proudly serving the tri-state area." The guide calls adjectives unquotable because they say nothing a machine can verify or a customer can act on.